**Why an older Claude Desktop loses all web access after an allowlist change**

Suppose a device running Claude Desktop on third-party (3P) reaches nothing after an allowlist edit: the agent's shell commands connect to no host, Web Fetch in the Claude tab fails, and the built-in browser opens no site for Claude. Check the app version. Releases older than 20.3155.0 skip two things in the egress allowlist `allowedEgressHosts`: entries written as objects, such as `{ "host": "*", "tools": ["WebFetch"] }`, and the `$packageManagers` value. A list made only of these looks empty to them. Update the devices to 20.3155.0 or later first, and introduce those entries afterward.